**What's the shortest way to build a Managed Agents text block in Java SDK v3?**

Use the new factory method: `BetaManagedAgentsTextBlock.of("Hello Claude!")`. In Java SDK v3, for Claude API version 2026-10-21, the builder fills in a required type that has only one possible value. A class that this change leaves with one required field gains a factory method that takes that field.

The builder still works once you delete the `.type(...)` call:

```java
// Before
BetaManagedAgentsTextBlock block = BetaManagedAgentsTextBlock.builder()
    .type(BetaManagedAgentsTextBlock.Type.TEXT)
    .text("Hello Claude!")
    .build();

// After
BetaManagedAgentsTextBlock block = BetaManagedAgentsTextBlock.builder()
    .text("Hello Claude!")
    .build();
```

The enum `BetaManagedAgentsTextBlock.Type` is gone from this beta class, so the older form can't be kept.